**Old hook, server, or monitor code still running after a Claude Code plugin update**

After a copied plugin (one that runs from a cached copy) updates in the middle of a Claude Code session, four kinds of components go on pointing at the earlier version's path: MCP servers, LSP servers, hook commands, and monitors. The fix depends on the component. Monitors change over only when you restart the session. For hooks and both kinds of servers no restart is needed, because running `/reload-plugins` points them at the new path.